# What deleting a background session removes in Claude Code

Agent view, opened with `claude agents`, is the Claude Code screen that lists background sessions: full conversations that keep running with no terminal attached. The feature is in research preview, so its interface and shortcuts may change. Before editing files, a dispatched background session normally moves into its own git worktree, a separate working directory under `.claude/worktrees/`. Deleting a session therefore affects three things: the row, the transcript, and the worktree.

There are two ways to delete. In agent view, press `Ctrl+X` twice on the session's row. From a shell, run `claude rm <id>`. The session then disappears from the list, unless Claude Code refuses the deletion. The transcript survives either route: it stays on your machine, and `claude --resume` reaches it.

The two routes treat a worktree that Claude created differently. Agent view removes that worktree together with any uncommitted changes, so commit whatever you want to keep first. `claude rm` is more conservative: when the worktree has uncommitted changes, it keeps the worktree and leaves the session row in place.

Committed work can also block a deletion. Unpushed commits in the worktree are one reason Claude Code refuses to delete a session. To keep those commits, push them before deleting. Whenever Claude Code refuses because of the worktree, the message it shows tells you how to proceed, and you should follow it.

A worktree you made yourself is handled separately. If you created it and started the session from inside it, it stays on disk after deletion, through agent view or `claude rm` alike, and keeping or removing it is up to you.